NumbersGame MCP, the Claude marketplace plugin for QuickBooks Online and Xero, handles several actions beyond creating and updating records. Its listing says that it can apply credits, convert a purchase order to a bill, and void or delete what shouldn't be in the books. It can also email invoices, estimates and purchase orders to the customer, and attach supporting documents to any record.